**Q: I keep shared instructions in a folder elsewhere on my machine and link to them from each project. Claude Code now reports the file wasn't loaded since "it's read from outside your working directories, where reads are blocked". How do I get it loading?**

Move the file, or the target its link points to, inside the working directories, then start a new session.

In Claude Code's `Instruction file not loaded` notice, that reason means two things are true together: the memory file resolves to a location outside the working directories, and the `permissions.blockReadsOutsideWorkingDirectories` setting is on. What counts is where the file resolves, so a link inside your project doesn't help when its target is outside. If you want the restriction to apply, no action is needed, and the session runs without that file's instructions.